**My Claude agent runs a long chain of tools and users stare at a spinner. I was going to show them the model's mid-loop thoughts, but I really just want a short status message and no reasoning. What fits?**

Use progress updates. That is the Claude Platform feature for giving users a status line between tool calls while keeping reasoning off the screen.

The mid-loop thoughts you have in mind come from interleaved thinking, which is Claude's reasoning about a tool result before its next call or its answer. You can read that reasoning in the Messages API by setting `display` to `"summarized"` in the `thinking` parameter, but what comes back is reasoning, the very thing you want to avoid showing. For a status line alone, progress updates are the right choice.